**Q: How does the job-post-builder interview guide handle scoring and the debrief afterward?**

The worked example for job-post-builder, in Anthropic's Small Business plugin, uses a scoring rubric with 1/3/5 anchors, written specifically for the role rather than generically. For its made-up Senior Product Manager hire, the anchors are written for a payments PM role. The example anchor for "Ownership" gives a 5 to someone who "proactively identified checkout failure mode no one asked them to track, drove fix, documented for team."

The debrief guide has two instructions. Interviewers share their scores before any discussion, and the debrief focuses on the scores that diverge.